Sometimes the code behind a tool should run in the developer's own application instead of being executed by Anthropic. Claude Managed Agents handles this with an exchange of events. The agent announces the call by emitting `agent.custom_tool_use`. The application executes the tool only if that call is allowed, then reports back with `user.custom_tool_result`. Tools that work this way are called custom tools, as distinct from prebuilt tools and MCP tools.